Whether artifacts in Claude Desktop may embed videos, and whether they may use devices, became two separate boolean settings on 2026-12-24. They were added with v20.3155.1, whose changes also cover 20.3155.0 from earlier that day. Embedded videos are controlled at the JSON path `artifacts.embeddedVideosEnabled`, or by the MDM key `artifactsEmbeddedVideosEnabled`. Device use is controlled at `artifacts.deviceAccessEnabled`, whose MDM key is `artifactsDeviceAccessEnabled`.